**Passing in a web page the user didn't write**

A recipe-planning app by Aleksei fetches web pages and glues their text onto the end of whatever the cook typed. He worries about two things: the page's words look like the cook's own, and some fetched text begins with a slash.

The TypeScript Agent SDK has a specific way to send text the user didn't write, such as a fetched page or another agent's output. It goes in as its own message, separate from the user's, with these settings:

- `isSynthetic` set to `true`
- `origin`, the field that states a message's provenance, left unset
- `client_composed` set to `true`, so that text starting with `/` doesn't run as a command

Aleksei now sends two messages. The cook's typed request carries `origin` set to `{ kind: "human" }`, and the page text travels alone with `isSynthetic` and `client_composed` both `true`.